Devon, a backend engineer at a ticketing company, was about to add a counter to his own database to track how many times an agent's configuration had changed. He also needed to know what to store after setup succeeded.

The agent object in the Claude API's Managed Agents beta already carries both. A 200 response from Create Agent (`POST /v1/agents`, sent with `anthropic-beta: managed-agents-2026-04-01`) includes fields like these:

```json
{
  "id": "agent_011CZkYpogX7uDKUyvBTophP",
  "type": "agent",
  "created_at": "2026-03-15T10:00:00Z",
  "updated_at": "2026-03-15T10:00:00Z",
  "archived_at": null,
  "version": 1
}
```

He saves the `id`. The `version` number is the agent's current version: it starts at 1 and increments when the agent is modified, so it replaces his counter. The `created_at` and `updated_at` timestamps and the null `archived_at` complete the record.